**My AWS credentials files aren't in the usual place. Can I tell Claude Desktop where to look?**

Yes, use `inferenceBedrockAwsDir`, which Claude Desktop on 3P (third-party inference) shows as **AWS config directory**. It is a string key, available since version 1.2581.0, that points to the folder holding the AWS config and credentials files. When no bearer token is set, it defaults to `~/.aws`.

One exception matters: the Bedrock Mantle provider ignores this key. Mantle, Amazon Bedrock's Anthropic-native API surface, authenticates with a bearer token instead of the AWS SigV4 credential chain, so changing the directory has no effect on a Mantle deployment.